**Which Claude model for which job: Montgomery County Food Bank's practice**

A Claude customer case study records how Montgomery County Food Bank, a Texas nonprofit, matched Claude models to tasks. The choices below describe one organization's practice.

**When the answer is unknown.** Jay Martin, Marketing and Communications Manager, told staff to use Claude Opus 5.5 when they don't know the answer to what they're asking. Across sourcing, fleet scheduling, donor stewardship and strategic planning, Claude Opus 5.5 handled most of the food bank's daily tasks.

**When the shape of the result is already clear.** Martin's advice was to use Claude Sonnet 5.5 when staff already know how they want the result to look and want Claude to be the workhorse.

**When the problem is among the hardest.** The food bank gave its most difficult strategy and data problems to Claude Fable 5.1. Two data projects are credited to Claude Fable:

- *Record matching.* Martin and Stephanie Arend, Data Analytics Manager, wanted a past volunteer to appear in the right email and donor lists for targeted campaigns. Third-party import tools never closed the gaps between the donor, email and volunteer platforms. With Claude Fable the two began to match records across all three, and email bounces fell.
- *Monthly reporting.* The food bank reported that a monthly reporting spreadsheet went from a week of work to 30 seconds with Claude Fable and Claude in Excel.

**What stays out.** The team keeps donor records, which hold personal information, out of Claude.